**I assumed I could whitelist some activity types and blacklist others in the same compliance activities call. Is that right?**

It isn't. On `GET /v1/compliance/activities` in the Claude Compliance API, `exclude_activity_types[]` and `activity_types[]` cannot be combined, so each request uses one or the other. With `activity_types[]` you get only the types you list. With `exclude_activity_types[]` the listed types are dropped from the results.

Exclusion suits the case where you want nearly the whole feed minus a few frequent events. This request leaves out workspace member views and listings:

```
GET /v1/compliance/activities?exclude_activity_types[]=platform_workspace_member_viewed&exclude_activity_types[]=platform_workspace_members_listed
```

When you only care about a few types, name them in `activity_types[]` and leave the exclusion parameter off.